**Q: Lots of our users already have last year's version of our Zoom Meeting SDK Windows app installed. I heard there's a cleanup command to run before upgrading them, and that it needs admin rights. True?**

Yes, on both points. The Zoom plugin's deployment guide, in Anthropic's knowledge-work-plugins repository, says that when users upgrade from an older version of the app, this command should run with administrator privileges before the new version is installed:

```cmd
cptinstall.exe -uninstall
```

Its purpose is to ensure that users who had an older package can use the share function normally. The order matters: the command comes first, and the installation of the new version follows.